Over a year, Devan built up careful rules in his company's Claude Enterprise organization: analysts hold one role, contractors another, and each sees different models. The company is now switching to Claude Desktop on a cloud provider, and he wonders whether those rules will follow the users.

He should plan to rebuild them. Custom roles and model access settings are set in the Claude Enterprise organization. Claude Desktop on 3P, which is Claude Desktop running on a third-party cloud provider, works differently: the organization's own configuration decides which models the model picker offers. Before the move, Devan can record what each role and model access setting currently allows in Claude Enterprise. That record gives him a reference for setting up model access again in his Claude Desktop on 3P configuration.